Agentic software engineering built on Claude, paired with 25+ years of industry expertise, is what one Anthropic partner says it offers. The company reports more than 11,300 employees in the DACH region and across Europe and counts itself among the largest IT service providers in Germany. It is adesso SE, which the Claude Marketplace's service partner directory lists at the Select tier.